**Q: Can I revise a Runway Agent video with loose feedback, like I'd give a human editor?**

Yes, that is how notes work in Runway Agent. A user can say something like "make the opening punchier," just as they would to an editor. Claude, which serves as the agent's reasoning layer, turns each note into a change and proposes options that fit the format. To do this it draws on the Runway skill in use, which holds the best practices and quality bar that Runway's Technical Artists wrote for that type of output.